Before a contractor starts on a script that lists Claude's Slack channel settings for a climbing gym chain, the chain's admin asks what access to hand over. The script will only read, and the admin would rather not grant more than it uses.

The script needs the Claude Tag API, and eligibility comes first: the API is in beta, under the beta header `experimental-claude-tag-2026-10-21`, and only Claude Enterprise organizations can use it. The credential is an Enterprise Admin API key, and an audit of settings requires a single scope, `read:claude_tag`.

With that key in the `ANTHROPIC_API_KEY` environment variable, the Python SDK can read a channel by its `slch_` ID:

```python
import anthropic

client = anthropic.Anthropic()

channel = client.beta.organization.claude_tag.slack_channels.retrieve(
    "slch_011CZkZmRt4vNq8sHbYw2KdX",
    include_inherited=True,
)
```